**Q: Our analysts write requirements and then hand them to designers. What happens to that split in Anthropic's AI-native SDLC playbook?**

A: The two phases collapse into a single prompted session in Stage 2: Design. Claude takes the accepted intent.md, the proto-spec that records what the originator wants, and produces one requirements and design spec, saved as spec.md. The organization's skills for brand, security, compliance and UX constrain that spec, and Claude flags areas of concern. The playbook grants that the traditional arrangement, where analysts formalize an idea and designers parse it back into a design, exists for accountability, but it calls the separation slow and lossy.